`reference/cad-adapter.md` is a reference file of the `design-space-explore` skill in the Claude for Manufacturing plugin. The skill, which generates CAD variants in Autodesk Fusion, tells Claude to load this file at Step 1. It describes the CAD backend that sits behind the skill's interface, along with the connector behaviors that are to be read before the first call is made.